Every security setting is switched on for a bike-share operator's fleet agent, and the developer is ready to call the review complete. The setup also includes a mapping-vendor key, a home-written unlock function, the team's own MCP server, and machines that the team hosts itself.

All four lie outside what the Claude Managed Agents (beta) security settings cover:

- **A key's permissions.** The settings do not limit them. Limit them at the service that issued the key, here the mapping vendor.
- **Custom tools.** The unlock function runs in the operator's application, and the settings do not secure it.
- **MCP servers.** The team's server is not secured by the settings.
- **Self-hosted infrastructure.** The team's machines are not secured by them either.

The developer asks the vendor for a narrower key and reviews the other three separately.